To find out which classic OAuth scope a Zoom API is tied to, a developer using the Zoom plugin for Claude can consult a list drawn from https://developers.zoom.us/docs/integrations/oauth-scopes/. It pairs scopes with their associated APIs, and under the Zoom IQ heading it covers families such as `iq_conversation`, `iq_deal`, `iq_playlist` and `iq_team`, alongside others. That list is the file `classic-scopes.md`, stored at `partner-built/zoom-plugin/skills/oauth/references/classic-scopes.md` in the anthropics/knowledge-work-plugins repository on GitHub.